**Four error codes and their Anthropic Go SDK versions**

The Anthropic Go SDK (anthropic-sdk-go) added these error codes across three releases in late 2026:

- `image_dimensions_too_large` was added in 2.13.0 (2026-11-20).
- `api_key_requester_unconfirmed` was added to the Admin API in 2.16.0 (2026-11-30).
- `user_profile_cleared` was added to workspace updates in 2.16.0 (2026-11-30).
- `organization_url_fetch_disabled` was added in 2.18.0 (2026-12-03).